Claude Desktop users can copy files from a remote session's folders to their own device, and administrators can decide which files qualify. One setting covers downloads from SSH hosts and from Code sessions in WSL: `remoteFileDownloads`, set to `limited`, `all`, or `none`. Versions before Claude Desktop 5.1231.0 ignore the value. On those versions, users never get more than the `limited` set of downloads, whichever value the administrator chose.